Marketing manager Olivia starts a branding run, moves on to other work, and returns an hour later to find that Claude asked a question in the first minute and has been waiting since. Her workaround is checking the tab every few minutes.

Her team's app is based on Anthropic's AskUserQuestion HTML previews demo, a TypeScript project on the Claude Agent SDK. In it, the server's `canUseTool` callback blocks until someone answers Claude's `AskUserQuestion` call in the browser.

The team's developer can add a `PermissionRequest` hook that sends a Slack message, a push notification or an email whenever `canUseTool` is about to block. The hook is an extension to build on top of the demo, and it is useful when the flow runs asynchronously and the user isn't watching the tab, which is Olivia's case.